While building a travel itinerary planner, a developer tries `"display": "titles"` in the `thinking` field to show travelers what Claude is figuring out. The Claude API answers with a 400 error, though the value is spelled correctly.

The request lacks a beta header. Beta headers give access to experimental features and new model capabilities before they become part of the standard API. Thinking titles, the short status lines that stream while Claude thinks, are one such beta feature, and their header is `thinking-display-titles-2026-12-01`. It goes on each request.

With the Python SDK, he uses the beta client and lists the header in `betas`:

```python
with client.beta.messages.stream(
    model="claude-opus-5-6",
    max_tokens=16000,
    betas=["thinking-display-titles-2026-12-01"],
    thinking={"type": "adaptive", "display": "titles"},
    messages=[{"role": "user", "content": "Plan five days in Lisbon."}],
) as stream:
    for event in stream:
        if event.type == "thinking":
            print(event.thinking, end="", flush=True)
```

Here `client` is `anthropic.Anthropic()`. The request must stream for titles to arrive.